The memory-management skill in Anthropic's productivity plugin (GitHub repository anthropics/knowledge-work-plugins) splits what Claude knows about a workplace into two tiers. Working memory is a `CLAUDE.md` file in the current working directory, which the skill calls a "hot cache". Deep memory is a `memory/` subdirectory, and it holds the full knowledge base. The skill lists the two locations this way:

```
- **Working memory:** `CLAUDE.md` in current working directory
- **Deep memory:** `memory/` subdirectory
```